The preview of fine-tuning for Claude 3 Haiku in Amazon Bedrock launched on July 10, 2024, in the US West (Oregon) AWS Region. At launch it supported text-based fine-tuning with context lengths up to 32K tokens, and Anthropic said it planned to introduce vision capabilities in the future. Customers requested access by contacting their AWS account team or by submitting a support ticket in the AWS Management Console.